**Sorry if this is basic, but I got about thirty sequences out of Binder Gauntlet and they look sort of alike to me. What should I expect in terms of diversity, and how do I know they aren't just copies of something?**

The Binder Gauntlet guide in Anthropic's anthropics/life-sciences repository sets two standards. First, a good panel is structurally varied, and the report states how that variety was measured. In the guide's words, "Thirty sequences on one backbone are one bet, not thirty." Second, no design is a copy: none shares long stretches of sequence with the target, its natural partners or any binder in the structures or controls you supplied, and the report says how this was checked. That comparison covers only those sequences. A wider novelty search is left to you as a hand check.